**Confirming that every agent saw the clock**

Before adding your own tools to a time-aware agent team, run it once and read back what the run recorded: the answer, what the agents were told, the elapsed-time lines shown to each agent, and the order of events. In the Claude Cookbook notebook "Multi-agent teams under latency pressure and budgets" (Python, Messages API), this check is the smoke test, and four functions print those views from the dict that `run_team` returns.

```python
result = await run_team(QUESTION, latency_pressure=True)
print_summary(result)       # the answer
show_first_prompts(result)  # what the agents were told
show_clock_lines(result)    # clock lines per agent
show_timeline(result)       # the timeline
```